# Worked example: planning 720p capture with the Zoom Meeting SDK for Windows

A developer wants raw 1280x720 video and raw audio from a meeting. The plan follows the Windows Meeting SDK reference in the partner-built Zoom plugin, found in Anthropic's knowledge-work-plugins repository.

**Picking the controller.** `IMeetingService` exposes five controller getters: `GetMeetingVideoController()`, `GetMeetingAudioController()`, `GetMeetingRecordingController()`, `GetMeetingParticipantsController()` and `GetMeetingChatController()`. Each returns a pointer to the matching interface. Raw recording starts from the third, which yields an `IMeetingRecordingController*`.

**Gating the start.** After a null check, the code asks whether recording can begin.

```cpp
IMeetingRecordingController* recordCtrl =
    meetingService->GetMeetingRecordingController();
if (!recordCtrl) return false;

if (recordCtrl->CanStartRecording(false, 0) == SDKERR_SUCCESS) {
    return recordCtrl->StartRawRecording() == SDKERR_SUCCESS;
}
recordCtrl->RequestLocalRecordingPrivilege();
return false;
```

Any result other than `SDKERR_SUCCESS` from `CanStartRecording(false, 0)` skips `StartRawRecording()`. The reference's example treats this as a need for host, co-host or recording permission, so it requests the privilege and returns false.

**Choosing the resolution.** The value for 1280x720 is `ZoomSDKResolution_720P`.

```cpp
videoHelper->setRawDataResolution(ZoomSDKResolution_720P);   // 1280x720
```

One larger option exists, `ZoomSDKResolution_1080P` at 1920x1080. The smaller ones are `ZoomSDKResolution_360P` (640x360), `ZoomSDKResolution_180P` (320x180) and `ZoomSDKResolution_90P` (160x90).

**Preparing for audio.** The developer's audio code has to read uncompressed PCM with 16-bit, little-endian samples. The reference lists mono (1 channel) or stereo (2 channels) and gives 32000 Hz as the typical sample rate.